A data engineer named Ines keeps a folder of small scripts that pull funnel and retention figures from Amplitude whenever a colleague asks. She would rather have colleagues ask Claude in their channel.

The API key route of the Claude Tag Amplitude connector, labeled **Paste an API key**, does this job. Claude runs analytics queries such as event segmentation, funnels, and retention through Amplitude's Dashboard REST API. The route works with Amplitude's US or EU data center and needs a project API key plus a secret key generated for this connector.

Ines should also pair the connector with a plugin that covers Amplitude, so Claude knows how to call the REST API. The plugin is added on Claude Tag's **Skills and plugins** tab. The key pair has no read-only option in Amplitude, so setup also includes restricting the credential to `GET` requests.